Reviewing your own records, as opposed to making clinical decisions or getting medical advice, is the stated purpose of a health records connector in the Claude marketplace. The warning is explicit: "It is not a clinical decision-making tool and does not provide medical advice." That sentence belongs to the listing for Flexpa, a connector from the health data interoperability company of that name.